The example response for Get Plugin Marketplace, the Claude API endpoint `GET /v1/organizations/plugin_marketplaces/{marketplace_id}` in the Plugins API for Claude Enterprise organizations, shows sample values for several fields of a `PluginMarketplace` object. This excerpt gives five of them as they appear in that one example, with the other fields omitted:

```json
{
  "default_installation_preference": "auto_install",
  "owner": {
    "type": "organization"
  },
  "source": "directory",
  "sync_status": "success",
  "type": "plugin_marketplace"
}
```